Someone who already has Bitsight access and wants to ask plain-language questions about vendor risk, alerts, findings, threat intelligence, or security ratings can do so inside a Claude conversation. Their existing Bitsight access is what the answers draw on. The tool for this is the plugin named Bitsight, which is listed in the Claude marketplace with an "Add to Claude" option.